A `server_tool_use` block named `web_search` records a search that Claude made with the Claude API's web search tool. In a typical Messages API response with a direct search, it follows a `text` block stating Claude's decision to search, and it holds an `id` and the query:

```json
{
  "type": "server_tool_use",
  "id": "srvtoolu_01WYG3ziw53XMcoyKL4XcZmE",
  "name": "web_search",
  "input": {"query": "claude shannon birth date"}
}
```

Next comes a `web_search_tool_result` block whose `tool_use_id` repeats that `id`, and then `text` blocks that carry `citations`. The search count appears in `usage.server_tool_use.web_search_requests`.